Two similar requests get different treatment under the partner-built Common Room plugin. "Show me all accounts in the workspace showing buying signals" asks for a broader view, so Claude is told to drop the segment scope. "Show me accounts showing buying signals" gets the default and is limited to My Segments, the segments belonging to the signed-in user. That default covers account research, prospecting and briefings, and it is set out in the plugin's guide to Common Room's `Me` object.